**Q: Can I have a spoken back-and-forth with Claude while it's busy on a task? I looked for that in Cowork and couldn't find it.**

The answer depends on where you're working. In the new Claude experience, voice mode, where you talk and Claude answers aloud, works in any conversation, and that includes conversations in which Claude is working on a task.

Claude Cowork is different: voice mode isn't available there, which is why you couldn't find it. Cowork does offer dictation, which converts your speech to text so that you can enter prompts by speaking, though dictation isn't a two-way spoken conversation.